**Q: My coworker is on vacation and her nightly agent needs a small edit plus one manual run today. I have admin rights on our self-hosted Claude Managed Agents server, so I assume I can do both?**

Admin rights don't cover either action. On a self-hosted server, permissions on a scheduled deployment (an agent set to run at fixed times) split like this:

* **Only the creator** can update it, unpause it, or run it manually.
* **An administrator** can read, pause, or archive anyone's.

You can look at her deployment and you can stop it, but the edit and the manual run have to come from her. Think before pausing it while she's away, because you won't be able to unpause it yourself.